The renewal-tracker skill in Anthropic's commercial-legal plugin (claude-for-legal repository) states three limits on its role. It does not cancel contracts; it tells the team when to decide. It does not decide whether to renew; it surfaces the deadline and the business owner. And it does not read contracts to find renewal dates, since that happens at review time. A register entry lacking a renewal date was therefore added manually, and someone needs to fill in the gap.